Trail condition digests on a hiking club's PHP website occasionally end halfway through a paragraph. The developer's workaround reruns the whole script with a bigger hard-coded limit.

The PHP SDK's beta tool runner, which loops over Claude's tool calls, can retry just the cut-off turn. The loop compares `$message->stopReason` with `BetaStopReason::MAX_TOKENS->value`, reads the current limit from `getParams()`, and stops at a ceiling the developer picks. Below that ceiling, `setMessagesParams()` sets a doubled limit. The call makes the runner skip its automatic append, so the truncated message is discarded and the next iteration retries.

```php
use Anthropic\Beta\Messages\BetaStopReason;

$maxTokenCeiling = 8192;

foreach ($runner as $message) {
    if ($message->stopReason === BetaStopReason::MAX_TOKENS->value) {
        $current = $runner->getParams()['maxTokens'];
        if ($current >= $maxTokenCeiling) {
            break;
        }
        $doubled = min($current * 2, $maxTokenCeiling);
        $runner->setMessagesParams(['maxTokens' => $doubled]);
    }
}
```

Parameter keys are camelCase, matching the named parameters of `toolRunner()`, so the key is `maxTokens`.